Someone who has skills enabled on a claude.ai account and doesn't want Claude Code terminal sessions to download them can stop it with `syncClaudeAiSkills`. The counterpart for plugins does two things, halting the loading of plugins enabled on that account and halting downloads of new ones, and its name is `syncClaudeAiPlugins`. Neither key belongs in the project's `.claude/settings.json`. Put them in the user file, the local file `.claude/settings.local.json`, or the managed settings that an organization deploys.